The closing-checklist skill in Anthropic's corporate-legal plugin (claude-for-legal repository) checks the `## Matter workspaces` setting in the practice-level CLAUDE.md. If `Enabled` is `✗`, the default for in-house users, it works from practice-level context. If workspaces are enabled but no matter is active, it asks: "Which matter is this for? Run `/corporate-legal:matter-workspace switch <slug>` or say `practice-level`." It then loads the active matter's `matter.md` for matter-specific context and overrides, and writes outputs to that matter's `matters/<matter-slug>/` folder. The skill is instructed never to read another matter's files unless `Cross-matter context` is `on`.